**Q: For each way of authenticating, which workspace does the Anthropic Terraform provider end up in?**

It depends on the credential's type and OAuth scopes.

- **Federation profile:** It acts in its federation rule's workspace. When the rule covers all workspaces or more than one, it acts in the workspace given by the profile file's own `workspace_id` setting. The provider block's `workspace_id` doesn't choose it.
- **Login:** It acts in the workspace you picked when you signed in, and otherwise in the organization's default workspace.
- **Workspace-scoped Developer API key:** It acts in the workspace it's scoped to.

The first two rules don't apply when the credential's only scope is `org:admin`. Such a federation or login token is organization-level and acts in no workspace.